**Q: Zoom RTMS is a single WebSocket that carries everything, right?**

No, Zoom RTMS requires two WebSocket connections. According to the manual WebSocket example in the Zoom plugin for Claude (anthropics/knowledge-work-plugins), the first is the signaling WebSocket, which serves as the control plane and handles the handshake, heartbeat and start/stop. The second is the media WebSocket, the data plane, which carries audio, video, transcript, chat and share content. The example tracks the two kinds of socket in separate maps, each keyed by stream ID:

```javascript
const signalingConnections = new Map();
const mediaConnections = new Map();
```

A client opens signaling first and learns the media URL from the signaling handshake response.